Tracing her family tree, a retiree keeps asking an AI assistant about tiny villages and long-forgotten parish names. It always produces an answer, and she has started to suspect that some of them are guesses.

One short sentence can help. Telling an AI such as Claude upfront "It's ok if you don't know" is a way to reduce hallucinations, the errors in which a model makes something up. AI models are trained to be helpful and want to give some answer even when unsure, and questions about real but little-known places are among the likeliest to produce invented details. The retiree can open her message like this: "It's ok if you don't know. What was this village called before it was renamed?" The phrase reduces hallucinations rather than ruling them out, so she should still double-check names and dates.